Medical-school flashcards get generated in one study app from lecture slides kept in cloud storage. Each slide deck goes to Claude Opus 5.6 through a link that stops working after an hour, and students often return the next morning. The developer was about to build a permanent public mirror of every deck, fearing that a renewed link would count as an edited message.

No mirror is needed. Claude Opus 5.6 has preserved thinking, where a change to an earlier message can invalidate the thinking after it, fail the Claude API's prefix check, and draw a 400 error. For a file sent by URL, however, the API compares the bytes it fetched. The address is not what gets compared. The app can sign a new URL for the same deck and substitute it, and the later thinking stays valid. This holds only while the file's content is unchanged.